# Questions about Claude Code subagent behavior

A subagent is a worker that Claude Code runs in a separate context window. A fork is the kind that does not start from a fresh context.

**Why does my subagent ignore my output style?**
It uses its own system prompt, so the output style you chose doesn't influence its responses. Forks are the one case where the style applies.

**Does a subagent get the same context window as my main conversation?**
Not necessarily. For a non-fork subagent, its own model sets the size. Hand work to a model with a smaller window and the subagent has that smaller window.

**Which branch does a subagent see in its git status?**
Claude Code reads a snapshot from your repository as a non-fork subagent starts. If the subagent has its own worktree of that repository, the branch, status, and recent commits are the worktree's. No snapshot exists outside Git or when it is switched off; see `includeGitInstructions`. Explore and Plan omit it in every case.

**Why is an agent missing from my subagent's sibling roster?**
The roster is a system reminder listing `main` and other named agents as valid `to` values for `SendMessage`. It is captured once, at startup, so later-named agents are absent. It appears at all only if the subagent has `SendMessage` and another agent has a name, given by Claude at spawn or as an agent team teammate.

**Explore skips CLAUDE.md, so why did it pick up a folder's instructions?**
Explore, Plan, and subagents with `omitClaudeMd` still load a subdirectory's `CLAUDE.md` and matching path-scoped rules once they work with files in that subdirectory.